**The Rate limits page and Claude Console Workspace limits**

The Rate limits page (platform.claude.com/usage/limits) in the Claude Console is where a Workspace's rate limits are set. Select the Workspace from the Workspace dropdown menu, click "Edit" next to a model, and set a limit for each model tier and limit type with the "Edit" control beside each option. The same page handles resets: selecting a model, leaving all fields blank in the Edit workspace rate limits modal, and clicking "Save" restores the organization rate limit.